# Troubleshooting: a Claude Meetings limit shows `previous_value: null`

**Symptom.** A report built on the Claude Compliance API endpoint `GET /v1/compliance/activities` shows an empty "before" column for a Claude Meetings limit. The update came from the `updates` array of a `ClaudeOrganizationSettingsUpdated` activity:

```json
{
  "type": "claude_meetings_reply_limit_members",
  "previous_value": null,
  "current_value": "require_review"
}
```

**Cause.** Each settings update carries `current_value` (the value right after the change) and `previous_value` (the value right before it), and both fields are optional and nullable. For the three meeting limits, a null `previous_value` has a defined meaning: the setting had not been set for the organization.

**What was in effect before.** The answer depends on the `type`.

- `claude_meetings_reply_limit_members` limits how replies from members' connectors post in meetings with only members and trusted guests (outsiders whom a member trusts). Null means members chose.
- `claude_meetings_reply_limit_guests` is the matching limit for meetings with other external guests. Null means the default applied.
- `claude_meetings_guest_call_limit` caps what Claude may do in meetings with other external guests. Null again means the default applied.

**Fix.** Label the null case per type, for example "not set (members chose)" or "not set (default applied)". Handle the string `"unspecified"` as its own value, since all three types list it separately from null. The two reply limits otherwise take `"members_choose"`, `"never_post"` or `"require_review"`. The call limit takes `"answers"`, `"asks_first"` (answer after a member approves) or `"only_transcribes"`.